**Someone put `AnthropicLimitedAccess` on the role our self-hosted sandbox worker uses, since it includes environment work. Is that more than the worker needs on Claude Platform on AWS?**

Yes. The narrowest AWS managed policy sufficient to run a self-hosted sandbox worker is `AnthropicSelfHostedEnvironmentAccess`. Attach it to the principal that your environment worker authenticates as. It names six actions and uses no wildcards:

- `GetEnvironment`
- `ProcessEnvironmentWork`
- `GetSession`
- `UpdateSession`
- `GetSkill`
- `CallWithBearerToken`

`ProcessEnvironmentWork` authorizes routes such as `GET /v1/environments/{id}/work/poll`, and `CallWithBearerToken` permits API key authentication. `AnthropicLimitedAccess` also grants inference, the `Get*` and `List*` read wildcards and every Claude Managed Agents action. The narrower policy still applies to `Resource: "*"`, as all five managed policies do.